**Adding `--base-url https://api.anthropic.com` to my admin login should be enough to bypass our proxy, right?**

It covers the login only. When `ANTHROPIC_BASE_URL` names a proxy or gateway, keeping a privileged Anthropic CLI token (one carrying `org:admin`) away from it takes three measures:

```sh
# 1. Keep the login off the proxy (--admin needs ant 1.39.0 or later)
ant auth login --profile admin --admin --base-url https://api.anthropic.com

# 2. Correct the profile's stored base URL
ant profile set base_url https://api.anthropic.com --profile admin

# 3. Drop the variable for each command on that profile
env -u ANTHROPIC_BASE_URL ant --profile admin models list
```

The second step is there because an existing `ant` profile keeps the base URL of its first login. The third applies to every command you run on the `admin` profile, so start each one with `env -u ANTHROPIC_BASE_URL`.